**Does the automatic breakpoint come free, on top of my manual ones?**

*I thought the limit of four only covered markers I write on blocks myself.*

The automatic breakpoint counts too. A Claude Messages API request has 4 cache breakpoint slots in total. When automatic caching (the top-level `cache_control` field) is combined with explicit breakpoints (`cache_control` on individual content blocks), the automatic one takes a slot like any other.

That leaves room for three explicit markers alongside it. A request that already contains 4 explicit block-level breakpoints and also sets the top-level field gets a 400 error, since no slot remains for automatic caching. To fix such a request, either remove one block-level marker or drop the top-level `cache_control`.